Midway through reorganizing its stored logins, a ski-school booking service has two sets for each instructor, an older one and a newer, partly filled one. Sessions receive both and keep using the older token.

List order explains it. In Claude Managed Agents (beta), a vault is a collection of credentials, and a session can reference several through `vault_ids`. When more than one vault holds a matching credential, the first vault with a match supplies it. MCP credentials match on `mcp_server_url`, the address of the server the agent connects to.

Placing the newer vault first gives it priority, as in this Python call:

```python
session = client.beta.sessions.create(
    agent=agent.id,
    environment_id=environment.id,
    vault_ids=[new_vault.id, old_vault.id],
    title="Instructor schedule",
)
```

For any server that `new_vault` has no credential for, the first match is the one in `old_vault`.